Ravi maintains a connector that is listed in the Connectors Directory. He wants to try a new build whose MCP App shows his company's whiteboard site in an `<iframe>`. His shortcut is to append `?build=next` to the listed address and add that URL to Claude, hoping it will be treated as a separate test connector.

The shortcut fails because Claude doesn't use the query string when it matches a connector's address to a directory listing. The address still matches, so the listing's rules for embedded sites (websites loaded inside an MCP App's view) apply.

Ravi should serve the new build at its own address. Added by URL and matching no listing, it can count as a custom connector, where the user allows origins in a conversation. That option is available to a limited set of organizations, and not in every conversation.